**Our customer has its own 8D form. I'm assuming the Claude for Manufacturing plugin fills in that one instead of some layout of its own. Is that correct?**

Yes. The root-cause-capa skill tells Claude to use the plant's or the customer's own 8D template. Its reason is that an 8D, the eight-discipline problem-solving report, goes to a customer against a contractual format. The skill's reference notes that many customers, especially in automotive and aerospace, contractually require the 8D format.

The template is captured during `onboarding`, the plugin's setup skill, which starts when you say "set us up" and takes a drop of whatever documents you have to hand. The root-cause-capa skill then drafts into the template captured there.